Searching a bike-share support bot's repository for old model names, a developer looks only for strings that end in a date. She assumes that the short names without a date are safe to leave alone.

They are not, because both lifecycle notices for the Claude API named each model by two IDs:

| Model | IDs | Status on the Claude API |
|---|---|---|
| Claude Sonnet 4.5 | `claude-sonnet-4-5-20250929`, `claude-sonnet-4-5` | Retired November 30, 2026 |
| Claude Opus 4.5 | `claude-opus-4-5-20251101`, `claude-opus-4-5` | Deprecated November 23, 2026; retirement set for January 22, 2027 |

From November 30, 2026, every Claude API request to Claude Sonnet 4.5 returned an error under either ID. Her search should cover all four strings. Anthropic recommended Claude Sonnet 5.5 and Claude Opus 5.5 as the respective replacements. Other platforms can have their own dates, listed under Model deprecations.